Six workspaces, six internal tools: a port authority's developers run berth scheduling notes, crane manuals search and four others on Claude Platform on AWS. They would like a record of Anthropic staff access for just one of them and wonder whether it's all or nothing.

That record is Access Transparency, which logs Anthropic personnel access to the data it covers. It turns on one workspace at a time. Two actions trigger it: turning on Enterprise Frontier Safeguards (EFS, in beta) for the workspace, or attaching a customer-managed key to it. Both triggers apply on Claude Platform on AWS, on Claude Platform, and on Claude Models on Google Cloud (Anthropic managed). On those last two, turning off Anthropic Human Review for the workspace also triggers it.

The team should choose the workspace deliberately, because Access Transparency can't be turned off afterward.